Preferences, workouts, routines, routine folders and exercises each have a matching get or search tool in one Claude marketplace plugin for gym training. In that order, the tool names are `get_user_preferences`, `get_user_workouts`, `get_user_routines`, `get_hevy_routine_folders` and `search_hevy_exercises`. All five belong to the plugin for Hevy, a mobile app in which users log exercises, sets, reps and weights.